**Q: My org handed me an Anthropic Console API key instead of a Claude plan. How do I get Claude Code in the terminal to use it?**

Set the key as an environment variable named `ANTHROPIC_API_KEY`, then start Claude Code:

```
export ANTHROPIC_API_KEY=sk-ant-…
claude
```

Replace `sk-ant-…` with your full key. The order matters here: export the variable first and run `claude` second.

This is the sign-in method for organizations that provide access through an Anthropic Console API key. People on a paid Claude plan take a different path, running `claude` and then `/login` and approving the request in the browser. If you aren't certain which method your organization uses, check with your administrator.